The `/status` command in Claude Code is how an Enterprise Admin Console administrator confirms an in-app sign-in. In-app sign-in is the second sign-in, made with `/login` in Claude Code, that connects a developer to the organization's cloud provider, Google Cloud or Microsoft Foundry. The administrator asks a developer to run the command:

```
/status
```

The row to check is **Google Cloud sign-in** for in-app Google or Workforce Identity sign-in, and **Microsoft Foundry sign-in** for in-app Entra ID sign-in.